A backend developer at a small startup also looks after the company's marketing site. He spends his day at the command line and dislikes breaking off to open a separate editor every time a headline needs changing.

If the site is managed by Flint, an AI website builder, the Flint plugin from the Claude plugin marketplace keeps that work where he already is. The plugin connects to Flint's platform via MCP, and through that connection he can do four kinds of things without leaving the terminal: create pages, update content, redesign sections and publish sites.

For the headline, he types a request in plain language, like this example from the plugin's listing:

```
Update the hero section to say 'Welcome to the Future'
```

Creating a page or publishing the site goes through the same terminal conversation.